**Q: Where do hand-written tests live in Anthropic's C# SDK repo? I was about to drop mine into `Services/` next to the similar ones.**

Put it somewhere else. The anthropic-sdk-csharp repository keeps hand-written tests outside both `Services/` and `Models/`. The single exception is the `*MultiClientTest` wrappers, which subclass the generated service tests and do belong there.

The rule comes from how `detect-breaking-changes` works. It compiles the copies of those two folders that are on `main`, not the copies on your branch. If a test in `Services/` or `Models/` stops compiling, editing it on a branch has no effect on that check, so the breakage can't be fixed from the branch.